The `w` key in Claude Code's `/copy` command writes the focused selection directly to a file. It bypasses the clipboard, which makes it useful when working over SSH. Claude Code added the key in version 2.1.72, released March 10, 2026. To use it, a person runs `/copy`, focuses the wanted selection, and presses `w`.